`/claude-api build-eval` appears by name in the closing part of a Claude API cost-optimization report when an eval is listed there as a prerequisite. The workflow behind that report, `/claude-api cost-optimize`, has a minimal eval recipe of its own in its validation step. `/claude-api build-eval` is the command for a project that wants a fuller eval than this recipe yields, after which the shortlisted cost levers can be measured against it.